An internal tools developer, Hannah, gets messages from coworkers whose requests are being refused. She wants her dashboard to tell people plainly when the reason is that they have used up the money allotted to them.

The Claude Code 2.1.333 changelog records an addition to the Gateway that gives her something specific to check. When a user has reached their spend limit, the Gateway's 429 response now carries this field and value:

```
error.details.error_code: spend_limit_reached
```

Hannah's code looks at a 429 response, reads `error_code` inside `details` inside `error`, and compares it with `spend_limit_reached`. A match means that this user's spend limit has been reached, and the dashboard can say so in those words.